**Q: Is there one place where I can see everything in Claude that's still pre-release? I'm new and keep stumbling on these features by accident.**

There is. The Claude Help Center has an article titled "Available beta and research preview features," and it includes a table of the features currently offered under those two labels across Anthropic's products. Beta and research preview are the labels for features that are still evolving and aren't yet generally available. The table has three columns: Feature, Category and Status. Clicking a feature's name takes you to more information about it. Follow those links before trying something, because availability varies by plan and each linked article is where you confirm which plans support the feature.